**Q: Starting a new long-running agent on the Claude API. Should compaction kick in at a token threshold, or is there something better?**

A: Compaction, the server-side edit that summarizes the conversation and carries on from that summary, has two forms: on-demand and token-threshold. Where your platform offers on-demand compaction, Anthropic's docs prefer it to the token-threshold form. The preference is conditional on availability, so check Anthropic's Compaction page for the feature's current status and the platforms that support it before you design around it. Whichever form you end up with, compaction saves money only in sessions long enough to need it, and the summarization call is billed like any other request.